**Q: My stdio MCP client cancels work by sending `notifications/cancelled`. I'm porting it to Streamable HTTP, so do I just POST that same message?**

No, close the stream. On the Streamable HTTP transport in revision 2026-07-28 of the Model Context Protocol (MCP), closing the Server-Sent Events (SSE) response stream of a request is itself the cancellation signal. The server doesn't expect a `notifications/cancelled` message.

`notifications/cancelled` is the only client-sent notification in the core protocol, and it is used only on the stdio transport. As a result, this revision of the core protocol defines no client-to-server notifications over Streamable HTTP at all. Keep the message in your stdio code path, and close the SSE response stream in your HTTP one.